**Briefing for sales managers: what the Common Room manager-report skill delivers**

The partner-built Common Room plugin in anthropics/knowledge-work-plugins includes a skill called manager-report, which instructs Claude on reporting how a sales team uses Common Room.

**Shape of a report.** The skill tells Claude to open with one sentence the manager can act on, such as "Two of your eight reps sent nothing to sequences last week.", and to follow it with the table. The report states the time window, the time zone and the teams covered. Where it matters, it says what a metric counts, for example "sends count attempts, successful or not". For trends, Claude is to offer a chart, as a chart or doc artifact if the client supports one.

**Sends.** Unless the manager asks otherwise, the figure reported is sends to sequences. The skill forbids adding sequence numbers to CRM numbers.

**Detail.** Individual actions appear only on request, or as five rows when preparing a 1:1. That query keeps the same filters and uses `metrics: ["actions"]` with `groupBy: ["action"]`. Its `limit` is 25 at most, because bigger pages exceed the response size.

**Saving a list.** Claude is to ask before it saves a list as a segment, showing the proposed name, record type and count, and to check for a same-named segment with `commonroom_list_objects`. Afterwards it reports additions and any rejections with their reasons. It then offers the next step through the contact-actions skill: enrolling the segment's contacts or adding them to a call list.

**Outside its scope.** Activity isn't an outcome, so questions about pipeline or meetings go to the roi-attribution skill.